**Telling which memory tools write on a Bedrock agent**

Four memory tools write and three read, for a Managed Agents agent on Amazon Bedrock as described by the public beta Anthropic Terraform provider. The writing group consists of `memory_append`, `memory_delete`, `memory_str_replace` and `memory_write`, so deleting counts as a write. The reading group is `memory_search`, `memory_read` and `memory_list`. This split comes from the schema description of `name` in the `configs` list of `tools.memory_toolset_20261030`, on the `anthropic_beta_bedrock_agent` data source.

```text
tools.memory_toolset_20261030.configs.name
```